After moving its language-tutoring app's workspace to a new bucket, a startup's cleanup script flags the old bucket as unused. The developer is about to delete it and remove Anthropic's permissions.

He should first read the old bucket's status under **Storage destinations** on the Claude Console's Data retention page. With customer-owned storage for Enterprise Frontier Safeguards (EFS, in beta), a bucket that once served a workspace and no longer serves any is shown as **Draining**. In that state the customer has to keep the bucket and leave Anthropic's access to it in place, so the script must skip it.

A second status, **Deleting**, means something different: Anthropic is finishing a delete of that storage destination. A destination marked **Deleting** can't be used, so the developer can't point a workspace back at it. Both statuses apply to Amazon S3 and Google Cloud Storage buckets.